Fatima watches the model bill for a nonprofit's volunteer scheduling tool. A developer pushes often without accepting the bot's proposed fixes, and she asks whether each push pays for them again.

In the pull request review crew from anthropics/claude-quickstarts, an earlier fix stays in the offer at no model cost if it still applies, still passes, and its earlier review did not fail it or object to it. The comment says it was carried from an earlier push, that its tests ran again, and that it was not reviewed again. When the run has new fixes to review, the carried ones are reviewed with them.

A fix that no longer applies or passes goes back to the patcher, the agent that writes fixes. Fixes to one file are checked in the order they were made, each on top of the one before.